**Q: Can we let a few people try Claude for Intune now and build the Intune protection policy later?**

Do it in the opposite order. Claude for Intune, the managed version of Claude for iOS for Enterprise plan organizations, signs an employee out right away when no Intune app-protection policy applies to them. Your early testers would be signed out as soon as they signed in.

Create the app-protection policy before anyone signs in. It has to meet two conditions: it includes Claude for Intune, and it is assigned to everyone who will use the app. A person left out of the assignment has no applicable policy and gets signed out.